A brand manager notices that AI-built pages keep ignoring rules from the style manual, and he suspects the manual was summarized before the model saw it. He asks whether feeding in the whole document makes a difference.

Gradial's experience, told in Anthropic's case study on its use of Claude Opus 4.7, says it does. In Gradial's evaluations, one of two capabilities separating current Claude models from the others tested was the 1-million-token context window, the amount of text a model can take in at once, with maintained reasoning quality. Co-founder and CEO Doug Tallmadge said: "When we can feed the model a full brand guideline document, a page's complete component structure, and detailed authoring instructions without needing to compress or chunk, the output quality goes up measurably. Less compaction means fewer lost constraints."